A graduate student on the Claude Pro plan leaves her laptop open overnight so that coding work and recurring jobs can keep running. She assumes that running them in the cloud would take a higher plan.

It doesn't. Claude Code cloud sessions and cloud scheduled tasks are available on all five subscription plans: Pro, Max, Ultra, Team, and Enterprise. Artifacts are on all five as well. Her Pro plan already includes the three features, as long as she signs in with her claude.ai account, since plan features don't apply to a cloud provider login or an Anthropic Console API key.

One condition would matter if she later joined a company on the Enterprise plan: cloud sessions there require a seat that includes Claude Code. Enterprise organizations with the HIPAA configuration applied also have some plan features turned off.